**Q: Looking at the GLG plugin for Claude, I get the impression that my own calls and the library are handled by separate tools. Am I reading that correctly?**

Yes. The GLG plugin's tool list in the Claude marketplace has one group for the user's own calls and another for the library, with four tools in each. The call tools are My Calls, Search My Calls, Get Call Transcript and Download Call Transcript. The library tools are Search Library, Library Transcript, Download Library Transcript and Library Event Details. Each group has its own search tool and its own transcript download tool, so someone looking for a remark from one of their own research calls would turn to Search My Calls, while Search Library is the search tool for the library.